A first-year graduate student discovers that the public study he was told to reanalyze mixes paired-end and single-end samples. He would like to see the choices before committing disk space.

For studies with multiple data types, the GEO/SRA acquisition guide in the nextflow-development skill of Anthropic's bio-research plugin recommends interactive mode, switched on with `-i`:

```bash
python scripts/sra_geo_fetch.py download GSE110004 -o ./fastq -i
```

The script prints a numbered menu of sample groups, each with its sample count, its range of GSM sample identifiers and its size. Option [0] downloads everything:

```
  [1] RNA-Seq (paired)
      Samples: 42
      GSM: GSM2879618...(42 samples)
      Size: ~87.4 GB

  [2] RNA-Seq (single)
      Samples: 7
      GSM: GSM2976181-GSM2976187
      Size: ~4.5 GB

  [0] Download ALL (49 samples)
```

At the prompt `Enter selection (0-2):`, typing 1 fetches only the 42 paired samples.